**`access_level` and `previous_access_level` in team-memory ACL activities**

`access_level` and `previous_access_level` are optional fields of the `claude_code_team_memory_acl_updated` activity, which the Claude Compliance API uses for changes to the Claude Code team-memory access list. `access_level` is the level granted to the RBAC group when `action` is `set`. `previous_access_level` is the level the group had before the change. It is absent when the group was not previously in the access list, and for removals it holds the access level that was removed.